**Pinning a plugin marketplace to an exact commit**

To fix a Claude Code plugin marketplace at one specific commit on a branch or tag, supply that commit's full ID as the marketplace's `ref`, which became possible in the November 13, 2026 release, version 2.1.325. Check everyone's version first. On any older client the clone of such a pin fails, and the marketplace no longer loads for that user.